**Decision guide: workflow run, advisor or repository skills in Claude Managed Agents**

Developers building on Claude Managed Agents often want an agent to do more than its basic configuration allows. The right feature depends on what is missing.

**The job is too big for one agent.** Suppose a session must get through several hundred documents, or gather material from many sources. Choose dynamic workflows, where the agent runs many agents in phases as a background workflow run. Turn them on with `multiagent: {type: "multiagent_20261001", workflows: {type: "enabled"}}`.

**The agent already has a roster of agents, and now a large batch job has appeared.** No choice between the two is forced. A roster and the enabled `workflows` setting can be used together in the `multiagent` configuration.

**The agent needs someone to consult partway through a turn.** Choose an advisor. Put `advisor: {type: "enabled", model}` inside `multiagent`, filling in `model` with the model that should give the advice. This is the fit when the need is a consultation during the work, where a workflow run is the fit when the need is volume.

**The team keeps its skills in the codebase and would prefer not to upload them.** Load them from the GitHub repository. Place them under `.claude/skills` at the root of the repository, which is where discovery looks when a session starts.

Two of these answers, workflows and the advisor, are settings within `multiagent`. The repository-skills answer concerns where files sit in the repository and when they are found.